**Should my service create a new agent for every request?**

I assumed a Claude Managed Agents agent is a throwaway config object, so my C# handler calls `client.Beta.Agents.Create` each time a user starts a task. Is that how it's supposed to work?

**Answer:** No. In Managed Agents (beta), agents are persistent. An agent, meaning its name, model, system prompt and tools, is created once and referenced by its ID after that. Take the `Create` call out of the request handler, keep the agent's ID, and pass that ID when you start a session:

```csharp
var session = await client.Beta.Sessions.Create(new()
{
    Agent = agentId,
    EnvironmentID = environmentId,
});
```

Here `agentId` and `environmentId` are the values you stored when the agent and its environment were first created.